**Model request, outcome evaluation and workflow run events in a Managed Agents session**

For model request events in a Managed Agents session, the Claude API's beta List Events endpoint accepts the types `span.model_request_start` and `span.model_request_end`. Outcome evaluation has three: `span.outcome_evaluation_start`, `span.outcome_evaluation_ongoing` and `span.outcome_evaluation_end`. All five share the `span.` prefix. Workflow runs have status types (`workflow_run.status_running`, `workflow_run.status_idle`, `workflow_run.status_ended`), phase types (`workflow_run.phase_started`, `workflow_run.phase_ended`), plus `workflow_run.created` and `workflow_run.error`, which together form the `workflow_run.` group.